A wedding planning service keeps three kinds of material for each couple: venue notes typed into a form, vendor contracts saved as PDFs, and a day-of timeline made of short entries. Its developer wants every answer from the planning assistant to point back to the passage it relied on, whatever the format.

The citations feature of the Claude API handles all three, and all active Claude models support it. Each piece of material goes into a Messages API request as a `document` block with `"citations": {"enabled": true}`. Three document types exist: plain text suits the notes, PDF suits the contracts, and custom content, a list of text blocks that the developer defines, suits the timeline.

A document can travel inside the message as text, as base64 data or as a URL. It can also be uploaded through the Files API and referenced by its `file_id`.